**The trade-off of LLM-based re-ranking**

LLM-based re-ranking sends merged vector and BM25 search results to Claude, which reorders them for the user's question. As presented in the Claude Academy course "Claude with Amazon Bedrock", it significantly improves search accuracy because it draws on Claude's understanding of context and relevance. The cost is higher latency, since the retriever has to wait for Claude's response before it has the final order.